**Could someone show a complete TypeScript example of a configured Claude Agent SDK session? I can't work out how to get the final text out.**

Import `query` from `@anthropic-ai/claude-agent-sdk`, loop over the messages it yields, and print `message.result` once a successful result message arrives:

```typescript
import { query } from "@anthropic-ai/claude-agent-sdk";

for await (const message of query({
  prompt: "Summarize the open TODOs in this repo",
  options: {
    model: "claude-sonnet-5",
    allowedTools: ["Read", "Glob", "Grep"],
    maxTurns: 8,
    cwd: "/path/to/repo",
  },
})) {
  if (message.type === "result" && message.subtype === "success" && !message.is_error) {
    console.log(message.result);
  }
}
```

The check has three parts: the message type is `"result"`, its subtype is `"success"`, and `is_error` isn't set. Replace `/path/to/repo` with one of your own projects, and the summary of its open TODOs prints when the result message comes in. Note that `allowedTools` pre-approves those tools without removing others.